**I'm writing an internal glossary for our EFS rollout. What exactly goes under "Safety Correspondence"? Should user prompts be on the list?**

Leave prompts off. In Enterprise Frontier Safeguards (EFS, in beta), Safety Correspondence covers three things:

- Safety Cases
- Safety Notices
- your Safety Case Responses

Prompts and responses are never part of it. Watch the naming in your glossary, because "Safety Case Responses" are your organization's responses, not the model's output. Prompt and response content falls under other terms: Sealed Safety Data is the encrypted form that your team can't read, and a Transcript is the readable copy of a prompt and response.